A revenue operations analyst has been asked to review an AI research tool before her team tries it. Her first question is practical: where does the tool get its facts about a prospect, and does it look only at the public web or also at what her company already knows?

For Tome's AI sales assistant, the answer is both. Anthropic's case study says that Tome pulls data from a company's sales and marketing stack, meaning the software those teams already work in. Alongside that internal data, it draws on external sources like financial filings, websites and news. Tome gathers the material, and Claude analyzes it to produce insights about the target account, including a summary and the account's key strategic initiatives.